A product manager at a subscription business follows a handful of key figures through the metrics her data team has defined in Tableau. She asks a colleague whether the connection between Tableau and Claude has any tools for those metrics and their definitions.

The answer lies in the Pulse metric tools of the Tableau plugin for Claude, which Tableau makes and which appears in the Claude marketplace. The listing names three:

```
list-all-pulse-metric-definitions
list-pulse-metric-definitions-from-definition-ids
list-pulse-metrics-from-metric-definition-id
```

All three begin with "list". Read by name, the first lists all Pulse metric definitions, the second lists definitions starting from definition IDs, and the third lists Pulse metrics starting from one metric definition ID. The second name ends in the plural `ids` and the third in the singular `id`, a detail worth copying exactly.